Support staff at an online bookshop get a chat alert whenever the returns-handling Claude agent starts a run. The alert shows only an ID such as `sesn_abc123`. The developer wants to turn it into a clickable link to a view of that run.

Claude Managed Agents (beta header `managed-agents-2026-04-01`) makes a session's trace viewable at a URL built from the session ID that `POST /v1/sessions` returns:

```
https://platform.claude.com/workspaces/default/agents/sessions/<session_id>
```

For the session above, the link is:

```
https://platform.claude.com/workspaces/default/agents/sessions/sesn_abc123
```

The `default` segment is right when the API key belongs to the Default workspace. If the bookshop's key is in another workspace, the developer replaces `default` with that workspace's ID. The alert template therefore needs two values: the workspace segment, which follows from the API key in use, and the session ID, which comes from each response.